HIPAA readiness is available on Claude Platform on AWS and is enabled in the Claude Console. It has three prerequisites: an active private offer for Claude Platform on AWS, an organization without a Zero Data Retention (ZDR) arrangement, and a Claude Console sign-in with the Admin role. The **HIPAA compliance** card can take a day or more to appear after the offer is accepted. Organizations that miss a requirement, or that still see no card, should contact their Anthropic account representative or the Anthropic sales team.